**A password appeared in message 2 and again in message 6**

Scrubbing both messages is half the job. The earliest occurrence sets the cutoff, so every thinking block after message 2 has to go as well, and Claude then proceeds without the reasoning they held. This applies under preserved thinking, on models such as Claude Sonnet 5.5, to secrets, personal data, and injected text alike. A related rule covers input: reserve `tool_result` blocks as the sole place for any file the user wouldn't expect Claude to trust.